**Q: What counts as my consent to a portfolio save in `/pre-meeting`, and can I attach conditions?**

The `/pre-meeting` skill in Anthropic's Claude for Financial Advisors plugin defines agreement as your own words, in the current conversation, agreeing to a save in the portfolio analytics platform. Four forms qualify: a yes to the save request, picking the option to save a new portfolio, agreement given the same way earlier in `/portfolio-rebalance-review` (accepting its current-against-proposed comparison included), or an unprompted statement such as "save whatever Advisor Center needs". A yes with a condition Claude can meet, such as a proxy or an exclusion, is agreement with that condition. A yes on a condition it can't meet, such as deleting the portfolio afterwards, is not agreement, and Claude says in a line that it can't.